A usage tier on the Claude API is a grouping of limits that applies to an organization. Each tier carries spend limits (maximum monthly cost) and rate limits (maximum requests and tokens per minute). The organization lands on its tier automatically rather than by picking one, and that placement is not fixed: moving to a higher tier over time is possible.